A logistics vendor sells software in which Claude clicks through warehouse desktop applications. Some customers buy through Google Cloud, others through Microsoft, and the vendor wants a model list that is out of beta on each route.

The feature is the computer use tool, which gives Claude screenshots with mouse and keyboard control. Four platforms share one list: the Claude API, Claude Models on Google Cloud (Anthropic managed), Claude Models on Google Cloud (Google managed), and Microsoft Foundry hosted on Anthropic. On these, the Messages API has the tool available for:

- Claude Fable 5.2, Fable 5.1 and Fable 5
- Claude Mythos 5.2, Mythos 5.1 and Mythos 5
- Claude Opus 5.6, Opus 5.5, Opus 5 and Opus 4.8
- Claude Sonnet 5.6, Sonnet 5.5 and Sonnet 5
- Claude Haiku 5.5

Microsoft Foundry hosted on Azure has a separate, shorter list.